The `supplier-quote-request` skill in Anthropic's Claude for Manufacturing plugin builds the request for quote (RFQ) that a plant sends to suppliers. It starts from one of two triggers: a direct request to source a part, or an approved supplier-caused nonconformance flag from Chain 5, the route by which a `root-cause-capa` finding reaches sourcing once a human owner approves it. With a flag as the trigger, the skill carries the flag's evidence forward, including `evidence_against` and the competing candidates. This keeps anyone from treating an exploratory search as a response to an established supplier failure.